**Attaching a workspace to a telemetry destination and detaching it**

The path /v1/organizations/telemetry_destinations/{destination_id}/workspaces/{workspace_id} puts the destination before the workspace, but Anthropic's Python SDK orders the arguments the other way: `workspace_id` leads, and `destination_id` can only be given as a keyword. A POST to that path adds the workspace and yields a `BetaTelemetryDestinationWorkspace`. A DELETE removes it and yields a `BetaDeletedTelemetryDestinationWorkspace`. The beta methods are `add(workspace_id, *, destination_id)` and `remove(workspace_id, *, destination_id)` on `client.beta.organization.telemetry_destinations.workspaces`, reached from the SDK client `client`.

```python
workspaces = client.beta.organization.telemetry_destinations.workspaces
added = workspaces.add(workspace_id, destination_id=destination_id)
removed = workspaces.remove(workspace_id, destination_id=destination_id)
```